Writing an IAM policy for a home-renovation planner, a developer hunts for permissions named after the small things: one event, one saved login, one remembered note. He finds none and wonders whether the list is incomplete.

Nothing is missing. On Claude Platform on AWS, the sub-resource routes nested under Claude Managed Agents sessions, vaults and memory stores have no IAM actions of their own. They use the parent's actions, and the HTTP method picks which one:

```text
Parent          GET              POST and DELETE
Session         GetSession       UpdateSession
Vault           GetVault         UpdateVault
Memory store    GetMemoryStore   UpdateMemoryStore
```

So `GET /v1/sessions/{id}/events` needs `GetSession`, `POST /v1/vaults/{id}/credentials` needs `UpdateVault`, and `DELETE /v1/memory_stores/{id}/memories/{id}` needs `UpdateMemoryStore`. He should identify the parent resource in each path, then grant its Get action for reads and its Update action for writes and deletions beneath it.